A safe, secure and steerable model for a science-first approach is what one medicines company says Claude's commitment to mechanistic interpretability provides. Its testimonial on Anthropic's life sciences page also says that AI is reshaping its research and development from end to end and yielding deeper biological insights, among them novel approaches for patient selection. The company behind these claims is AstraZeneca.